# Once at startup, then once per call: a worker's timeline

A Python worker that serves MCP (Model Context Protocol) tools as custom tools for Claude Managed Agents (beta) does some work a single time and other work repeatedly.

**Before launch.** Create the working directory, for example `/workspace`, because it must exist when the worker starts. Supply `ANTHROPIC_ENVIRONMENT_KEY` and `ANTHROPIC_ENVIRONMENT_ID`. The Claude API key in `ANTHROPIC_API_KEY` belongs to the separate script that declares the tools. That script uses plain `AsyncAnthropic()` and runs wherever agents are created, not on this host.

**At startup.** The worker builds `AsyncAnthropic(auth_token=environment_key)` as `client`, opens `mcp_session` in an `async with` block, initializes it and stores the tool listing in `listed`. Still inside that block, it converts the tools and starts serving:

```python
from anthropic.lib.environments import EnvironmentWorker
from anthropic.lib.tools.agent_toolset import beta_agent_toolset_20260401
from anthropic.lib.tools.mcp import async_mcp_tool

mcp_tools = [async_mcp_tool(tool, mcp_session) for tool in listed.tools]
await EnvironmentWorker(
    client,
    environment_id=environment_id,
    environment_key=environment_key,
    workdir="/workspace",
    tools=lambda env: [*beta_agent_toolset_20260401(env), *mcp_tools],
).run()
```

`async_mcp_tool` pairs one listed tool with the session and yields something the worker can run. The `tools` argument is a factory: given `env`, it returns the built-in toolset and the wrapped tools as one list.

**On every call.** The agent emits `agent.custom_tool_use`. Provided the call is allowed, the worker passes it from the sandbox to the MCP server on your network. It then posts the server's response as `user.custom_tool_result`.

No connection step appears in that per-call sequence. The worker reuses the session from startup, and that one session must stay open for the worker's entire life, which is why `.run()` is awaited within the `async with` block.